A corporate treasurer is watching how far swap rates sit from government bond yields, since he wants a read on financial conditions before his next funding discussion. Working out that gap by hand at several maturities takes time.

The LSEG Financial Analytics Plugin, a partner-built plugin in Anthropic's anthropics/financial-services repository, covers it in step five of its `/macro-rates` command. Claude is told to call the `ir_swap` tool in two stages, list and then price, at three tenors: 2Y, 5Y and 10Y. For each tenor it computes the swap spread:

```
swap spread = swap rate minus government yield
```

With the three spreads in hand, the command has Claude assess financial conditions. The treasurer finds the figures in the swap spread table of the finished dashboard.